Any one of three signs on an MCP tunnel's page in claude.ai marks it as a research preview tunnel: the **Connect tokens** section is missing, a **Beta token** is shown, or a **Beta** badge is shown. For these tunnels, the installed release decides whether the Claude Enterprise connection, tool-call and failure checks can be used. Below the minimum, either upgrade from research preview or get in touch with your Anthropic account team. The minimum is release 3.0.0.